**Does `otlpContentCapture` set to `[]` work on old Claude Desktop installs?**

*Q: Our fleet has mixed Claude Desktop versions. If I deploy `otlpContentCapture` as `[]` everywhere, every laptop goes metadata-only for Cowork, right?*

Only on versions that honor the key. With `otlpContentCapture` set to the empty list `[]`, Cowork sessions that run on that device carry no content in their OpenTelemetry events.

Claude Desktop versions before 1.15962.0 ignore both this key and the organization's **Content capture** checkboxes, and they can send content. Version 1.26832.0 or later follows both settings, so update the older machines to at least that version. The key takes effect when Claude Desktop restarts.